**Q: I've worked through the Zoom plugin's Linux Video SDK bot and now want participants' video. Where should the subscription go?**

The example marks `onUserVideoStatusChanged` as the place for it. In the session-join example of the Zoom plugin, found in anthropics/knowledge-work-plugins, this `BotDelegate` callback takes an `IZoomVideoSDKVideoHelper*` and an `IVideoSDKVector<IZoomVideoSDKUser*>*` listing the users whose video status changed. As written, it logs each user's name and does not subscribe to anything. A comment shows where to add a subscription if one is needed:

```cpp
for (int i = 0; i < count; i++) {
    IZoomVideoSDKUser* user = userList->GetItem(i);
    if (user) {
        printf("[EVENT] Video status changed for: %s\n", user->getUserName());
        // Subscribe to video here if needed
    }
}
```